**Saving history at shutdown without calling the API**

During a shutdown, an application may have a moment to save its conversation history and no reason to contact Claude. That is sufficient for closing an async tool call that was still running. The application records the ending in its stored `messages`, and Claude reads it the next time the conversation goes to the Claude API. Only when the conversation is still active does the ending get sent promptly, as part of the next request. In both situations the block involved is a `failed` result.